# Maintaining the MCP Inspector catalog from the command line

The MCP Inspector keeps a catalog, a file of named server entries that a run can select with `--server`. A typical Inspector CLI run connects to a server, sends the one request named in `--method`, prints the result and exits. Three methods work differently: `servers/add`, `servers/edit` and `servers/remove` write to the catalog and open no connection to any server.

These methods are not a second implementation of catalog editing. They run through the code behind the server list in the Inspector's web client. When an entry carries `env` values or client secrets, those values go to the Inspector's secret store in exactly the way they would if someone had entered them in the UI. A web client that is already running picks up whatever the CLI changed.

Deletion covers both places where an entry's data lives. This command drops the entry named `my-renamed-server` from the catalog and deletes the secrets stored for it:

```bash
mcp-inspector --cli --method servers/remove --server my-renamed-server
```

The example uses the installed `mcp-inspector` binary. Without a global install, use `npx @modelcontextprotocol/inspector` in its place.

Two limits apply. The three methods can change only the writable catalog, which is the one chosen by `--catalog`, by `MCP_CATALOG_PATH` or by default, and they refuse a `--config` file. If the secret store is held in memory, a write that supplies `-e` environment values is refused, and so is a `--rename`, because the secrets would disappear when the run exits.